# How to add a skill to a Claude Code plugin

A skill is a `SKILL.md` file of instructions that Claude can load when its description matches the task, and that the user can also run as a command. These steps assume a Claude Code plugin named `my-plugin` that already loads.

1. **Create a directory for the skill.** Each skill gets its own folder under `skills/`, for example `skills/review/SKILL.md`.

2. **Write a `description` in the frontmatter.** Claude uses it to know when the skill applies:

```markdown
---
description: Reviews a pull request for style and test coverage. Use when asked to review code.
---

Review the changed files. Report style problems first, then missing tests.
```

3. **Work out the command name.** The pattern is `/<plugin>:<directory>`, which makes this skill `/my-plugin:review`. A `name` field in the frontmatter swaps out the final segment only; the `my-plugin` prefix remains.

4. **Decide who may invoke it.** The skill's frontmatter controls whether Claude, the user, or both can invoke it.

5. **Check and load it.** Run `claude plugin validate .` in your shell from the plugin directory, then run `/reload-plugins` in the running session or start a new one.

**Shortcut for a one-skill plugin.** If the plugin has neither a `skills/` directory nor a `skills` key in its manifest, `.claude-plugin/plugin.json`, you can put `SKILL.md` directly at the plugin root and it loads as a single skill. In that layout, set `name` in the frontmatter. Without it, a marketplace install names the skill after its cache directory instead of after your plugin.